`[Array]` in the log output of the Anthropic TypeScript SDK is a shortened nested value. It shows up with the default logger, `globalThis.console`, which prints request and response headers and bodies; Node.js and Bun abbreviate nested values, so the `messages` field appears as `[Array]`. Not every logger includes headers and bodies. Pino, for example, prints the message text and nothing more.